A builder who wants to know which UX (user experience) principles count most when AI does the implementation can find them in a 15-minute Claude Academy lesson. The same lesson explains why asking AI to "make it look good" yields nothing useful, and how to turn the kind of critique meant for a colleague into a description AI can carry out. It belongs to the course "AI Fluency for Builders", where it is Lesson 7, titled "Discernment for user experience".